When a download from a remote host fails with `Couldn't download <name>`, or the download option isn't there at all, the cause in a Claude Desktop SSH remote session can be that the host's SFTP is turned off or broken. In that state only text files of up to 1 MiB download. The same missing SFTP service takes away four other things: the Changes pane, attaching files to a message, previews of images and documents, and any plugins that the app would copy over from the device.